With DataHub's MCP server, AI agents can search across three kinds of data assets: datasets, dashboards and pipelines. Search is followed by a second step, in which the agent pulls ownership, governance policies, quality signals and documentation to understand what it is looking at. DataHub's plugin listing in the Claude marketplace describes both steps.